Anthropic's On-Call Kit, published in the GitHub repository anthropics/oncall-kit, is a reference implementation that puts Claude in a team's incident channel to investigate alerts and post first-pass diagnoses. Its playbooks and templates are written for a CI and build-infrastructure on-call, because that is the worked example the kit uses. The README states that nothing binds the kit to CI, so a team whose rotation covers a different kind of system can adapt it to that on-call instead.